Plaid Developer Tools, a plugin in the Claude marketplace on claude.com for monitoring, debugging and optimizing a Plaid integration, has four tools named in its listing. They appear under the heading "Tools" in this order:

```
plaid_debug_item
plaid_get_link_analytics
plaid_get_usages
plaid_list_teams
```

Every one of the four names begins with the prefix `plaid_`, and two of them continue with `get_`.